On the evening before a leadership meeting, a program officer is still building slides from clinic spreadsheets and wonders how much faster the job could go. Two people in the International Rescue Committee's (IRC) Claude Enterprise pilot gave concrete comparisons. One program user prepared analysis and slides for senior management in under 30 minutes, work that previously took a full day. A senior program coordinator described a larger change for portfolio-level synthesis: it once required more than a month of manual Excel work, and the coordinator said it became immediately available. Both results are individual accounts from the pilot, in which IRC staff loaded facility Excel files into an offline HTML dashboard built with Claude.